Branded presentations that once cost several people hours a week were produced in minutes after a finance team began using shared skills to generate them. Most of that team adopted the tool within a month, and finance was the first non-engineering group at the company to take up Claude. Anthropic's case study identifies the tool as Claude Cowork and the company as Mercado Libre.